**Reading timecodes in a video editor**

Timecodes in a video editing timeline turn to mush once a studio's agent shrinks its screenshots, and the developer considered writing a custom cropping tool. The computer use toolset (`computer_toolset_20260801`) on the Claude API already has one, the `zoom` member, enabled by default. Claude Opus 5.5 requests a full-resolution look at part of the screen like this:

```json
{
  "type": "tool_use",
  "id": "toolu_01Kf7k2WpB4zQx6sC9dR3hTf",
  "name": "zoom",
  "toolset_name": "computer",
  "input": { "region": [100, 200, 400, 350] }
}
```

`region` lists the top-left corner (100, 200) and the bottom-right corner (400, 350). The application captures that area at full resolution and returns an image that fits within its usual screenshot dimensions, with the aspect ratio preserved. Later coordinates still refer to the full screenshot, never to the zoomed image. An environment that can't zoom should disable the member through `configs`.